**Who uses the KMS key of an EFS bucket**

One AWS KMS key, the resource `RetentionKey`, encrypts the customer-held Amazon S3 bucket in the Enterprise Frontier Safeguards (EFS) CloudFormation template. Anthropic's roles receive key permissions that match their work on objects, which three roles illustrate.

The ingest role writes. Named `anthropic-efs-${RoleDigest}-ingest` and assumed with source identity `anthropic-efs-ingest`, it puts objects and aborts or lists the parts of multipart uploads under `slab/` and `media/`. Its key grant covers `kms:GenerateDataKey` and `kms:Decrypt`, the same pair that the maintenance role gets.

The read role reads. Named `anthropic-efs-${RoleDigest}-read` and assumed with source identity `anthropic-efs-read`, it gets and lists objects and versions under `slab/`, `media/` and `slab-manifest/`. Its key grant is narrower:

```yaml
- Sid: DecryptThroughS3
  Effect: Allow
  Action: ["kms:Decrypt"]
  Resource: {"Fn::GetAtt": [RetentionKey, Arn]}
  Condition:
    StringEquals:
      kms:ViaService: {"Fn::Sub": "s3.${AWS::Region}.${AWS::URLSuffix}"}
```

The folder grants of both roles also apply to the matching folders under `safeguards-data/`.

Two limits in that statement recur in the ingest and maintenance grants. `Resource` points at the bucket's own key and no other, and `kms:ViaService` makes the grant apply only to calls that come through S3.

The media-erasure role (source identity `anthropic-efs-purge`) sits at the far end, with no key permission at all. It neither reads nor writes objects. Its whole policy is `ListMediaVersions`, which lists versions with prefix `media/*` or `safeguards-data/media/*`, and `HardDeleteMediaVersions`, which permanently deletes versions there.